A skill that you keep for the Claude Code CLI in `~/.claude` may be missing when you work in Cowork, and the same goes for a plugin stored only there. The reason is where Claude Cowork looks: it takes what's enabled on your claude.ai account, synced at session start, and ignores that local directory. To fix this, add the item to your account in **Customize** (claude.ai/customize), **Plugins**, or **Explore**, depending on which entry the sidebar offers.